The HTTP status code and `error.type` together identify a Compliance API error, and both are part of the API contract. A few responses have the same status code and the same type. For those, read the code in `error.details.error_code` when the response carries one, for example `transcript_page_read_limit_exceeded` on a 400. When it carries none, the message tells the responses apart.